A hotel group publishes its brand pages at `example.com` and gives each property its own subdomain. The concierge agent has to read all of them, and the developer hopes that one wildcard will do.

One wildcard is not enough in Claude Managed Agents (beta). In an environment's `allowed_hosts`, `*.example.com` skips the bare domain, so a site with all its subdomains takes two entries. In the Python SDK:

```python
environment = client.beta.environments.create(
    name="concierge-agent",
    config={
        "type": "cloud",
        "networking": {
            "type": "limited",
            "allowed_hosts": ["example.com", "*.example.com"],
        },
    },
)
```

An agent that needs only a few hosts should have those exact hosts listed instead.

The wildcard-only mistake is easy to miss. When a web tool's `allowed_domains` has `example.com` and `allowed_hosts` has just `*.example.com`, the check at session creation treats the entry as covered and creates the session. The tool then returns nothing from `example.com` itself.